**Q: My lead keeps asking what we're getting out of all my Claude Code use. Is there an official tool that helps me answer that?**

A: Yes, the Receipts plugin is built for that conversation. It is listed in `claude-plugins-official`, Anthropic's plugin marketplace for Claude Code. Receipts generates a personal Claude Code impact report, which it calls "receipts", from your own session transcripts. Its README describes the purpose as preparing you "for the conversation where someone asks what all this Claude Code usage is actually buying." The report is personal: the material comes from your own session history, and the result is something you bring to the person who asked the question.